**Can I paste the values-file URL straight into `pg_restore -d`?**

*Backup test, self-hosted Claude Managed Agents, Kubernetes. I assume that the URL the server uses works unchanged, password and all.*

It needs editing first. Check three things in the string that you take from `migrate.database.url` (or `database.url`, if the former isn't set) in the server values file:

1. **Database name:** change it to `<database>_restored`, the second database that you created for the test.
2. **Password:** leave it out, because the command prompts you for it.
3. **Certificate path:** if the string has one, point it at a copy on the machine where you run the command.

The edited string goes where `<connection-string-for-restored-database>` appears in `pg_restore -d '<connection-string-for-restored-database>' --no-owner --exit-on-error`.